**How to start a discovery run with the Brand Voice plugin**

These steps cover the opening of brand discovery in Brand Voice, the Claude Cowork plugin that Tribe AI built as a Cowork launch partner (found under `partner-built/brand-voice` in the anthropics/knowledge-work-plugins GitHub repository). The behavior described is what the plugin's discover-brand skill tells Claude to do.

1. Decide whether you want a settings file. If `.claude/brand-voice.local.md` exists, Claude is to read from it your company name, the enabled platforms, the search depth (standard or deep), the max sources limit and any locations listed under "Known Brand Materials". Without the file, discovery uses all connected platforms at standard search depth.

2. Run the slash command:

```
/brand-voice:discover-brand
```

3. Read the orientation. Claude is to explain four stages, named Search, Analyze, Generate guidelines and Save, and to mention that the search usually takes a few minutes depending on how many platforms are connected. Raise any questions about the process now, because Claude is told to answer them first and to wait for your confirmation before going on.

4. Answer the scope question. It covers which platforms to search (all connected ones by default), whether to include Gong and Granola conversation transcripts or just documents, and any known locations to prioritize. The skill asks for one brief question, not a questionnaire.

5. Expect the save to come last. Brand voice guidelines go to `.claude/brand-voice-guidelines.md` in your working folder once you approve them, and the orientation message states, "Nothing is written until that step."